Priya administers accounts for a legal team in which a junior contracts specialist can open only some matters in Mitratech TeamConnect, while the deputy general counsel can open many more. She wants to know whether asking through Claude would let the junior specialist reach files that are closed to him today.

According to the Claude marketplace listing for the Mitratech Legal plugin, it would not. Each user signs in with their own TeamConnect account, so Claude sees and changes only what that user's TeamConnect permissions allow. The limit covers both reading and writing. When the specialist asks Claude to find a matter or update a field, his own permissions apply. When the deputy general counsel asks, hers apply.